**Where do all three Claude Mythos versions have classifier refusals? Any clouds with none?**

Classifier refusals are responses that a safety check declined, marked by `stop_reason` set to `refusal`. In the Messages API, Claude Mythos 5.2, Claude Mythos 5.1 and Claude Mythos 5 are all listed for them on the Claude API and on three cloud options: Claude Models on Google Cloud (Anthropic managed), Claude Models on Google Cloud (Google managed) and Microsoft Foundry (hosted on Anthropic).

Two platforms list no Claude Mythos model at all: Claude Platform on AWS and Microsoft Foundry (hosted on Azure). The remaining two, Amazon Bedrock and Amazon Bedrock (bedrock-runtime), sit in between with two Claude Mythos versions each.